Marisol runs a landscaping company and gets new inquiries all day. She has told assistants a dozen times which jobs she wants and which she turns down, and she doesn't want to explain it again each time a message arrives.

The speed-to-lead skill in Anthropic's Small Business plugin, kept in the GitHub repository anthropics/knowledge-work-plugins, is written to avoid that. Its reference file, `small-business/skills/speed-to-lead/reference/qualification.md`, holds the owner's qualification criteria, meaning the rules for which inquiries fit the business. The criteria are stored once and reused on every run. The file instructs Claude: "Read this before asking anything." Its reason is that re-interviewing the owner about their criteria on every run "makes a skill built for speed feel slow." Marisol's first set of criteria gets written into the file's Criteria section, which starts out empty, and later runs read it from there.